**Q: I registered a `localhost` redirect for browser sign-in, but Claude Desktop on 3P with Microsoft Foundry still gives `AADSTS50011` in the browser. Shouldn't `localhost` work?**

Use the literal address `127.0.0.1`, not `localhost`. With the browser flow of Entra ID sign-in (`inferenceFoundryAuthFlow` set to `browser`), `AADSTS50011` in the browser means that the redirect URI is missing from the app registration or does not match. Open the registration under **App registrations** in the Microsoft Entra admin center, go to **Authentication > Mobile and desktop applications**, and add this URI:

```
http://127.0.0.1/callback
```

If the same code appears with the broker flow, follow the OS identity broker troubleshooting instead.